**How does Claude get at my Padlet boards? Does it use some shared account?**

No shared account is involved. The Padlet connector, listed in the Claude marketplace under the tagline "Create and manage padlets", links your own Padlet account through OAuth. Once that link is in place, you can work with your padlets (Padlet's collaborative boards) directly in conversation with Claude. The boards you reach that way are the ones tied to the account you connected, since the link is to you as an individual Padlet user.